A data engineer's plugin adds a tool to Claude Code's tool pool through a hook. His organization turns the plugin on by its id in managed `enabledPlugins`, yet the tool never appears.

Claude Code's sec-default mod drops it. At `tool.list`, the event whose answer is the session's tool pool, the mod removes a tool that a `user`-tier hook adds wherever its `tool.register` rule would refuse that hook's plugin a tool. That covers two cases: while managed settings hold `allowedMcpServers`, and when the tool's whole name, compared fold to fold (ignoring letter case and runs of `-` and `_`), reads as a tool of a server or plugin the organization delivers.

Being vouched for through an `enabledPlugins` id earns no exception at this event. The `tool.list` answer does not say which hook added an entry, so the mod cannot attribute the tool to the trusted plugin.